# Design review: a data analysis helper on Claude Sonnet 4.6

**Proposal under review.** "Our helper runs on `claude-sonnet-4-6`. Analysts will paste the background of the dataset at the start of each conversation, and we will rely on the context window for everything else."

**Comment 1: replace the pasting with memory.** Claude's memory tool, tool type `memory_20250818`, exists for cross-conversation learning. Claude Sonnet 4.6 can note down what it learns and consult those notes later, like entries in a notebook. A data analysis helper built with memory and context management can remember dataset patterns and anomalies, store techniques that worked well, and build domain-specific insights over time.

**Comment 2: plan for a client-side implementation.** The author replied, "So we only name the tool and the rest is handled for us?" The memory tool is implemented client-side, so that part belongs to our application. It is a file-based system with its memories under the `/memories` directory, and the client-side design leaves full control with the developer.

**Comment 3: long sessions need their own answer.** Memory addresses what is lost between conversations, while a context window can also fill during one extended analysis. Add context editing, which manages context automatically. The proposal should state which of its two strategies it uses, tool use clearing or thinking management (the latter requires thinking to be enabled), and how the configurable triggers and retention policies will be set.

**Verdict.** Changes requested: add the memory tool and context editing, then resubmit.